**Questions and Answers: Living With the Semgrep Plugin for Claude Code**

*Does a developer have to remember to run scans?*
No. After the Semgrep plugin for Claude Code has been set up, it works automatically, and everyday use requires no further commands. Every code change gets a security scan that runs in the background.

*Does the plugin only check code after it is written?*
It also acts beforehand. Semgrep injects secure coding defaults, which are guidance intended to have Claude follow security best practices by default. The injection happens at session start and again with each prompt, so Claude receives secure coding guidance throughout a session.

*How does Claude reach Semgrep's analysis tools?*
The route is Semgrep's MCP server. The plugin connects to that server, and through it Claude gains access to Semgrep's full analysis capabilities.

*Which kinds of analysis are included?*
The capabilities include static application security testing, abbreviated SAST, along with software composition analysis, abbreviated SCA, and secrets detection.

*What powers these analyses, and how often do they raise false alarms?*
The plugin's listing in the claude.com marketplace attributes all of them to Semgrep's rule library, which it calls extensive. The same listing claims "minimal false positives," that is, few findings that report a problem which is not really there. Both characterizations are the listing's own.